**`max_tokens` and effort: two fixes for a missing answer**

`max_tokens` and the effort level are the two settings to adjust when a Claude Fable 5.2 request ends before writing text. Raising `max_tokens` enlarges the limit that thinking tokens count toward, which leaves room for both the reasoning and the reply. Lowering effort, the parameter that controls how deeply the model thinks, is the alternative. Turning thinking off is not a third option, because `thinking: {type: "disabled"}` returns a 400 error on Claude Fable 5.2.